`global.anthropic.claude-opus-5-6` is the Amazon Bedrock model ID for Claude Opus 5.6. It applies to the `bedrock-runtime` endpoint, which covers the `InvokeModel` and `Converse` APIs. The string differs from the plain `claude-opus-5-6` used on the Claude API and on Claude Platform on AWS, so Bedrock code that migrates to Claude Opus 5.6 needs the prefixed form.